**What can actually make content vanish behind an ID in the Claude Compliance API? Trying to explain a batch of 404s to my manager.**

There are three routes. A Compliance API delete call removes content permanently. A retention policy can remove it too. For a file or an artifact, a user may have deleted the chat it belonged to in claude.ai. That is why a 404 naming a resource, on an ID that used to work, usually means the content is gone.

"Usually" matters in your explanation. A bare `Not found` points to authentication or a bad path, and files or projects in the new projects experience can return 404 while they still exist.